A small accounting firm on the Claude Team plan decides that work chats should stay out of phone apps for everyone. Tom, the Primary Owner, can apply that through the Mobile app restriction setting, found on Team and Enterprise plans:

1. Open Organization settings > Capabilities > Claude mobile apps.
2. Pick an option under Mobile app restriction: No restriction, Block unmanaged apps or Block all mobile apps.
3. Confirm the change when it adds a restriction or tightens one.

The choice binds every user in the organization, so Tom's own phone is covered along with those of the other owners. A change can need up to 15 minutes to take effect, so a colleague's app working five minutes later is not a fault. Some things already open, such as a voice call, can run longer.